WG Member status in a Model Context Protocol (MCP) working group, the level for sustained contributors with demonstrated expertise, has three requirements. The candidate needs sustained participation over 3 months, with contributions of code, specification text, reviews or documentation. An existing WG Member or Lead must nominate the candidate. The Leads, Core Maintainers and Lead Maintainers must then raise no objection within 7 days. These requirements also hold in an interest group that has adopted the WG Member tier.